An internal model gateway keeps a hand-edited file of which Claude models may take over for which after a refusal. The platform team is tired of maintaining it and wants to fetch the answer in code.

The Models API provides it. On `beta/models`, the field `beta_model_info.allowed_fallback_models` holds a model's permitted fallback models, which are the ones that a `fallbacks` list or a credit-redeeming retry may name. The lookup works on the Claude API, Claude Platform on AWS, and Claude Models on Google Cloud (Anthropic managed).

The field appears only when the request sends a `server-side-fallback` beta. If the team sends just a `fallback-credit` beta, the response omits the field. When `allowed_fallback_models` is missing from their lookup, the beta on the request is the first thing to check.